**"Account creation is blocked" after a OneLogin login to Claude**

"Account creation is blocked" appears when a person authenticates through OneLogin single sign-on (SSO) but Claude finds no provisioned account that matches. In Enterprise plans and Console organizations using SCIM provisioning, it is a symptom of an email mismatch between SSO and SCIM. The outcome depends on one setting. With organization creation restricted, which is recommended, the person is blocked entirely. Without that restriction, the person bypasses the organization and creates or lands on a free personal account in place of their provisioned seat.